Golfers use a course's tee time assistant mainly to book slots, and they ask about the sky only now and then. The developer wants the weather tool available without having it sit in Claude's context during every chat, and she expects to need some wrapper format.

No wrapper is involved. With the tool search tool on the Claude API (Claude 4.5 and later models, such as `claude-opus-5-6`), she keeps the normal definition and adds `defer_loading` at the top level, beside `name`, `description` and `input_schema`:

```json
{
  "name": "get_weather",
  "description": "Get current weather for a location",
  "input_schema": {
    "type": "object",
    "properties": {
      "location": { "type": "string" },
      "unit": { "type": "string", "enum": ["celsius", "fahrenheit"] }
    },
    "required": ["location"]
  },
  "defer_loading": true
}
```

This tool loads only when Claude discovers it through search. The `tools` array also needs a search tool entry, which stays non-deferred.